A spreadsheet add-on asks Claude, through the Claude API, to explain tangled formulas in a small side panel. The model thinks before answering, and the developer throws away everything but the explanation. He wants that explanation to begin as early as it can.

He can set the `display` field on the thinking configuration so that nothing readable streams during the thinking phase. This choice can start the final text sooner, and it costs his panel nothing it was showing.

The setting has a clear limit. The model's thinking still runs in full; what can start sooner is the text that follows it. Hiding the thinking is therefore different from turning thinking off, which is a tradeoff that exchanges capability for seconds. To see whether the change helped, he should compare time to first text before and after, keep time to finish beside it, and run his eval.